# Questions about unavailable models in Claude Code on Amazon Bedrock

**My request failed because the model is unavailable. How do I keep going in this session?**
Open the model picker with `/model`, move the highlight to a model that your account can use, and press `s`. Claude Code switches the session you're in.

**Why does Claude Code report "AWS authentication failed"?**
That is how a `403` response shows in Claude Code. If the cause is a model that's unavailable to your account, switch with `/model` and the `s` key.

**I'm in auto mode. Can Claude Code move me to any available model?**
No. When Amazon Bedrock rejects the session's model as unavailable, a session in auto mode is switched only to a model that auto mode supports on Amazon Bedrock. If none of the models that Claude Code tries is available and you have no fallback model chain, the request fails.

**Does Claude Code remember that my account was refused a model?**
It can. The startup model checks test whether your account can use the models Claude Code plans to run, and a refusal they find can be kept on that machine for up to a day.

**Our administrator turned a current default model back on. When can I use it?**
Launch Claude Code once ten minutes or more have passed since the last check.

**Can I stop refusals from being remembered?**
Yes, with one environment variable, shown here for Bash or Zsh:

```bash
export CLAUDE_CODE_SKIP_MODEL_ACCESS_MEMORY=1
```